Teacher burnout is the problem behind one Claude-powered K-12 platform. According to Adeel Khan, a career teacher, "educators experience burnout at higher rates than any other profession." His company's response is to use AI to reduce the time that teachers spend on administrative tasks and prep work, leaving them more attention for student interaction. The company that Khan founded is MagicSchool, which Anthropic profiles in a customer case study.